The `-o` option, when added to the `info` subcommand of `sra_geo_fetch.py`, saves a GEO study's information to a JSON file. The script belongs to the nextflow-development skill in Anthropic's bio-research plugin, where `info` retrieves study metadata ahead of a download. This command writes the information for study GSE110004 to `study_info.json`:

```bash
python scripts/sra_geo_fetch.py info GSE110004 -o study_info.json
```